**Is a long list of prohibitions the safest Claude policy?**

*My director wants our nonprofit's AI use policy to open with everything staff must never do in Claude. More limits means safer, surely?*

A long list of limits tends to backfire: it reads as a warning, and staff stop using the ask-first route, where they bring higher-stakes work to the policy owner before starting. In Claude Academy's template for Team and Enterprise plans, the policy's second section sorts uses into three groups: what's encouraged, what needs a conversation first, and what's off-limits. Fill it in using the answers from your anonymous staff check-in. Lead with what you want staff to use Claude for, and keep the not-permitted list short.